A team that wants Claude present in its Slack channels, taking on tasks from the people who work there, is looking for Claude Tag. That is the name of the Slack integration that places Claude in a team's channels as `@Claude`. An organization needs a Team or Enterprise plan to use it, and the instructions for setting it up are published on claude.com.